`tool_choice` at `auto` is the starting point for replacing forced tool use on Claude Fable 5.2, where forcing returns a 400 error. Two additions complete the pattern. The instruction names the tool to call, and the tool gets `strict: true` (strict tool use) so that the call matches its schema.

```text
tool_choice: {type: "auto"}
```

If the forced tool existed only to obtain schema-valid JSON, JSON outputs replace it. Organizations with customer-managed encryption keys can use neither `strict` nor JSON outputs on Claude Fable 5.2.